**Q: So is Honk only for those big company-wide migrations at Spotify, or do people use it for everyday stuff too?**

They use it for much more than migrations now. Honk started as a tool to automate code changes and to schedule and orchestrate them over all of Spotify's repositories. According to Niklas Gustavsson, Spotify's Chief Architect and VP of Engineering, engineers figured out pretty quickly that it was useful for other things as well. His example was an engineer wanting to mention it on Slack and have it do a task for them. In his Office Hours conversation with Boris Cherny, Gustavsson said Honk has grown into a much more ubiquitous tool for Spotify.